**The request-side `Citations` field of a Go search result**

`Citations` on `anthropic.SearchResultBlockParam` is the setting in the Anthropic Go SDK that turns citations on for a Claude API `search_result` block, a block of developer-retrieved text. Its value is an `anthropic.CitationsConfigParam` whose `Enabled` field is set with `anthropic.Bool(true)`:

```go
Citations: anthropic.CitationsConfigParam{Enabled: anthropic.Bool(true)},
```

A second field with the same name exists on the response side. The one on `SearchResultBlockParam` configures the request, whereas `Citations` on each response `TextBlock` contains the cited text that comes back.